Security Center, the Claude Enterprise page for reviewing an organization's security settings, gives extra information when one of its security controls fails. For a failing control, the reviewer can see two things: why that control matters and where to change it. This comes in addition to the current value that every control on the page displays.